`url_sources` is an optional object on the web fetch tool of the Claude Messages API (`POST /v1/messages`). It decides which sources add to the set of URLs that `web_fetch` may fetch. Its three optional fields each cover one source: `client_tool_results` for results of client tools, `server_tool_results` for results of server tools, and `user_input` for URLs in user messages. When a tool definition omits `url_sources`, every source contributes.

```json
{
  "type": "web_fetch_20260318",
  "name": "web_fetch",
  "url_sources": {
    "client_tool_results": {"type": "none"},
    "server_tool_results": {"type": "all"},
    "user_input": {"type": "all"}
  }
}
```